**The session idles twice while my tool is working**

A client starts a custom tool, and before the tool finishes, the stream shows the session going idle two separate times, each listing that call's event ID. Nothing is wrong. The Claude Managed Agents (beta) session has async tools on and simply has no other work running while the tool is busy. Because the call is already underway, the client can disregard both events and send its result on completion. These are `session.status_idle` events with `requires_action`.